**Picking a block, mention, or emoji while typing in Claude Docs**

Adding a table, mentioning a person, or dropping in an emoji doesn't require leaving the keyboard in Claude Docs. Each starts a list that narrows as you continue to type; you step through it with the Up and Down arrows, confirm with Tab or Return (Enter on Windows), or back out with Escape. Typing / gives the insert menu, @ gives the mention list, and : gives the emoji list, and all three respond to those same keys.